The Below and Above tiers of a differentiated math lesson, meaning its below- and above-proficiency versions, each rest on one neighboring standard. Below is grounded in the single primary prerequisite standard, and Above in the single primary forward standard, both quoted verbatim. The `k12-lesson-differentiation` skill labels leaving out either one a critical failure. Claude retrieves them from the Learning Commons Knowledge Graph by passing the resolved standard's `caseIdentifierUUID` to `find_standards_progression_from_standard`, with `direction="backward"` for the prerequisite and `direction="forward"` for the forward standard.